**The tunnel check as a detour in the Claude Enterprise compromise response**

Responding to a compromised MCP tunnel in Claude Enterprise is a sequence of steps, and "Check each tunnel" is a side trip from that sequence. It has an entry, a body and an exit.

**Entry.** You run the check when a step of the response sends you to it. If an Owner's account could be compromised, that account is secured before the check begins. The scope is each active tunnel.

**Body.** For each tunnel, the goal is to learn whether its certificates and tokens are all accounted for. Four steps run in order:

1. List the certificate authorities (CAs) in use, by fingerprint.
2. Add any other CA that a proxy might still serve.
3. Allow for a CA whose fingerprint you have no record of.
4. Have the Owner compare the list with the tunnel's page.

The comparison can call for action in two cases, and they are ranked. An unknown certificate or token is considered first, and it leads to the response to a compromised tunnel. A revoked CA of your own is considered second. Only the first case that applies is followed, and on some tunnels neither applies.

One rule holds throughout. Revoking a CA makes requests fail immediately on installs that still use it, and an Owner can normally end that by adding the CA again. A CA whose key could be exposed must never be added again, so those installs recover only through replacement.

**Exit.** When the check is done, you go back to the step that sent you and continue from there. A tunnel that failed the check needs no second check.